Developers who want to pin a specific Claude snapshot don't need a date in the identifier. From the 4.6 generation onward, an ID without a date, for example `claude-sonnet-5-6` for Claude Sonnet 5.6, is its own pinned snapshot. Pointer behavior belongs to models older than the 4.6 generation, where a convenience name resolves to a dated ID. That convenience name is called the Claude API alias.